**Image region location with Claude vision**

Region location is a vision capability of Claude on the Claude API: given an image, Claude can find particular regions and label them. It returns bounding boxes, which are rectangles enclosing an element, or points. Typical targets are tables, form fields, chart elements and UI components. Developers rely on it in OCR pipelines, form extraction, chart parsing and UI element location, and more generally in any task whose next step acts on one specific area of the image.